# The Pattern Consistency Audit in Claude Cowork

A pattern consistency audit answers a question that comes up before new interface work begins: does the product already solve this problem somewhere? In this design use case for Claude Cowork, estimated at about 10 minutes, Claude locates every existing product surface that handles the same problem and then recommends which pattern to reuse. The audit happens before the designer proposes anything new.

## The Design plugin as a starting point

A plugin ships with skills that a user calls with a slash command. The Design plugin for Claude is built to accelerate design workflows from exploration through to pixel-perfect specs. It covers six areas:

- critique
- design system management
- UX writing
- accessibility audits
- research synthesis
- dev handoff

Two of the skills that ship with it are:

| Skill | What it does |
|---|---|
| `/design-handoff` | Generates developer handoff specs from a design |
| `/research-synthesis` | Synthesizes user research into themes, insights and recommendations |

The plugin suits a pattern consistency audit because its design-system skills are already structured to inventory components and cross-reference where those components live. An audit needs the same two things: a list of what exists and a record of where each item appears.

## When the plugin is unavailable

The Design plugin is optional for this use case. If an admin manages plugins and the Design plugin is not available yet, the designer skips that setup step. The audit prompt works without the plugin.